A formal vote is the second decision step for a Model Context Protocol (MCP) Working Group under SEP-2149 (Final, created 2025-01-15). It is triggered when a WG Member blocks during the lazy consensus period (the default step, where silence is consent), or when a Lead or three or more WG Members request it. Quorum is 50% of active WG Members. Routine matters pass by simple majority, and scope changes need a 2/3 majority. All votes are documented with rationale. Core Maintainer feedback is advisory unless explicitly stated as binding.